`data` is the nested object inside a Claude Managed Agents webhook payload. For a session event it contains five fields: `type` (the event type), `session_id`, `organization_id`, `workspace_id` and `id`. The `id` field is deprecated, so code that fetches the session reads `session_id`. This is the object for a session that has gone idle:

```json
"data": {
  "type": "session.status_idled",
  "id": "session_01XYZ...",
  "session_id": "session_01XYZ...",
  "organization_id": "8a3d2f1e-...",
  "workspace_id": "c7b0e4d9-..."
}
```